Setup token, your own CA, and your own server certificate are the three certificate options for MCP tunnels in Claude Enterprise. CA stands for certificate authority. The options differ in what you leave to the setup component, a part of the deployed tunnel stack. It handles both the CA and the server certificate under the first option, only the server certificate under the second, and neither under the third.